Tomás builds internal tools at a university lab. He wants a page showing who gained or lost access to shared projects, skills and plugins in Claude, and today he asks owners by message.

Two activity types in the Claude Compliance API feed cover both directions. `role_assignment_granted` records a role on a resource being granted, and `role_assignment_revoked` records one being revoked.

```
GET /v1/compliance/activities?activity_types[]=role_assignment_granted&activity_types[]=role_assignment_revoked
```

Both types share six fields. `resource_id` and `resource_type` locate the resource, with types such as "chat_project", "skill" or "plugin". `role` names the role, for example "skill:viewer" or "plugin:viewer". `target_id`, `target_type` and `target_email` describe the grantee. All six are optional and nullable, so Tomás's page has to render entries where any of them is missing or `null`.